The interview-prep skill, found in the human-resources plugin of anthropics/knowledge-work-plugins, recommends a diverse interview panel and gives its reason in four words: "Multiple perspectives reduce bias". It also calls for candidates to be scored, with the instruction "Use rubrics, not gut feelings". These are the fourth and fifth of the skill's five interview design principles.